**`'<source>' is not a valid GitHub owner/repo shorthand`**

Claude Code shows this message when a marketplace source contains a slash but isn't `owner/repo`, such as `github.com/owner/repo` or `gitlab.example.com/group/project`. A marketplace is a catalog of plugins. The shorthand is GitHub-only and must follow GitHub's naming rules, so a hostname or an extra path segment fails. Choose the form that matches the hosting:

* A repository on any host: the full clone URL
* A hosted `marketplace.json`: its `https://` URL
* A local checkout: `./path` or an absolute path

```text
/plugin marketplace add https://github.com/anthropics/claude-plugins-official.git
```